**`auth: {}` on a Bedrock upstream in `gateway.yaml`**

`auth: {}` on an Amazon Bedrock entry in the `upstreams` block tells Claude apps gateway to authenticate through the AWS default credential chain. The credentials come from the task role when the gateway runs on Amazon ECS, and from the IRSA (IAM Roles for Service Accounts) role when it runs on Amazon EKS.

```yaml
upstreams:
  - provider: bedrock
    region: <your-region>
    auth: {}
```

Set `region` to the same value as `$AWS_REGION` so the IAM policy's ARNs cover it.